A developer testing a Claude Code plugin may expect a dialog asking for its user configuration, the options defined as `userConfig`, and never see one. That is the behavior on two routes: starting Claude Code with `--plugin-dir`, which loads a plugin for a single session, and running `claude plugin install` in the shell. Neither brings up the dialog. To reach it, start a session in which the plugin is loaded and type `/plugin configure <plugin-name>`, substituting the name of your plugin.